**Signed out, but the gateway key still works**

Raúl runs IT for an engineering firm where Claude for M365 reaches its model through a company gateway. His offboarding checklist says "have the contractor sign out of the add-in," and he assumed that step killed every credential involved.

It does not. Signing out of Claude for M365 requests revocation only for the Claude account sign-in that the task pane holds. No other credential is revoked with the service that issued it. That leaves these unrevoked:

- connector tokens
- the tokens kept by Microsoft's sign-in library
- Vertex AI, Amazon Bedrock, and Foundry sign-ins
- a gateway token or API key

Sign-out deletes the stored sign-in and the connector tokens from the storage in use, but deletion from the device is different from revocation. Raúl's checklist should not count the sign-out step as revoking the gateway token or any cloud sign-in.